By the provisioning script's own count, it had added 82 service logins to a hotel group's Claude Tag Bundle. The next `POST /v1/organizations/claude_tag/bundles/{bundle_id}/credentials` nevertheless returned `400` with `credential_limit_exceeded`.

The script was counting only its own work. With the Claude Tag API, a beta available to Claude Enterprise organizations only, credentials can be added until a Bundle holds 100, and that total includes any that people added. Staff had added 18 by hand, so the Bundle was full.

To get the real number, the developer calls `GET /credentials` on the Bundle's URL, which returns a paginated list, and counts across all pages. `DELETE /credentials/{credential_id}` removes entries that are no longer needed. Any credential whose `read_only` is `true` can't be deleted through the API and has to be deleted by a person in claude.ai.